**Which files to skip when signing a Zoom Windows Meeting SDK build**

To avoid the file signing error `105035`, a build that ships the Zoom Windows Meeting SDK should leave eight files unsigned by its own signing step. Five are executables: `CptControl.exe`, `CptHost.exe`, `CptInstall.exe`, `CptService.exe` and `aomhost64.exe`. The other three are DLLs: `CptShare.dll`, `zzhost.dll` and `zzplugin.dll`. In the Zoom plugin's Windows troubleshooting guide, written for SDK v6.7.2.26830, this set is headed "Protected Files (DO NOT re-sign)".